**What values turn up in `provider` on `claude_chat_sync_source_created`? Just GitHub and Drive?**

More than those two. In the Claude Compliance API activity feed (`GET /v1/compliance/activities`), a `claude_chat_sync_source_created` activity marks the connection of a sync source, which syncs external content into Claude chats. Its `provider` field is a string naming the external provider that backs that source. Example values are `github`, `google_drive`, `outline`, `slack`, `salesforce`, `google_calendar`, `gmail`, `asana` and `mcp_resources`. These are examples of a plain string field, so avoid code that rejects any value outside the list. A trimmed activity for a Slack-backed source looks like this:

```json
{
  "type": "claude_chat_sync_source_created",
  "provider": "slack"
}
```